**Our release-notes script only needs to look up agents and their version lists. Do I really have to give it Claude User on Claude Models on Google Cloud (Anthropic managed)?**

No, `roles/claude.viewer` (Claude Viewer) is enough. Two read-only Google Cloud IAM permissions cover what the script does, and all three predefined roles include them: `roles/claude.admin`, `roles/claude.user` and `roles/claude.viewer`.

| Call | Permission |
| --- | --- |
| `GET /v1/agents` | `agents.list` |
| `GET /v1/agents/{agent_id}` | `agents.get` |
| `GET /v1/agents/{agent_id}/versions` | `agents.get` |

Listing an agent's versions falls under `agents.get`, and `agents.list` covers only the top-level list of agents. Grant the role on the Google Cloud project. If the script later has to create, update or archive an agent, it will need the User or Admin role.